**We're upgrading from the Claude Team plan to self-serve Enterprise. Can we pay for the upgrade by ACH?**

Not for the upgrade itself. An organization moving from a Claude Team plan to self-serve Enterprise, the plan bought online, pays by credit card during the upgrade. Once the upgrade is complete, open **Organization settings > Billing** and switch the payment method to ACH bank transfer. This differs from a brand-new self-serve Enterprise organization, which can choose ACH, credit card or debit card right at signup. Before switching, be aware that auto-reload for usage credits isn't available with ACH payments, and credits bought by ACH only arrive after the payment settles.